A person who built dashboards in Claude before the feature was renamed can go on using them, since those dashboards still work. The feature that queries a connected data warehouse or app and builds dashboards, data stories, narrated short videos, and letters was once called Claude Dashboards. Its current name is Claude Data.